**Checking the SDK before writing concatenation code**

Before writing a loop that glues streamed tool input together, a Claude API developer can check whether the Anthropic SDK in use already does it. Tool input streams as `partial_json` string fragments, and some component has to join them into one value. If the SDK lacks support for that, or if the developer wants full control over assembly, the loop gets written by hand. Otherwise the SDK can take care of the fragments itself, through the facility known as an accumulator helper.